**Two entries in our memory store flatly disagree. What resolves that?**

*One says we indent with tabs, and a newer one says spaces. I was about to write a cleanup script.*

Look at Dreams first, a research-preview feature of Claude Managed Agents built for this situation. Agents save to their memory stores while they work, and each write is local and incremental. Across many sessions, that leaves duplicates, contradictions and stale entries behind.

A dream reads the store together with past session transcripts and produces a new, reorganized store. Entries that are contradicted or out of date get replaced with the latest value, duplicates are merged, and new insights from the transcripts are surfaced. Your input store isn't modified, so you can check how the tabs-versus-spaces conflict came out before using the result.